`client.beta.sessions.retrieve()` is the Python SDK call that fetches a session after a Claude Managed Agents (beta) webhook names it. A handler parses the body, switches on `data.type`, fetches the resource by ID and acknowledges with any `2xx` status. In this fragment, `event` is the parsed webhook event and `notify_user` is your own function:

```python
if event.data.type == "session.status_idled":
    session = client.beta.sessions.retrieve(event.data.id)
    notify_user(session)
return "", 204
```

Every response outside `2xx` counts against the endpoint. Redirects are never followed, so a `3xx` disables it immediately, while other failures are retried.